ICH-E6 is the short name for the International Conference on Harmonisation (ICH) Guidance for Industry, E6 Good Clinical Practice: Consolidated Guidance. Helping investigators produce a comprehensive protocol that satisfies the standard set out in that guidance is the declared purpose of `FDA-Clinical-Protocol-Template.md`, the template included with the clinical-trial-protocol skill in Anthropic's anthropics/healthcare GitHub repository.